The `status` field on a HubSpot social post has one permitted value in the canva-creator skill of Anthropic's small-business plugin. The skill's HubSpot Campaign Staging Reference lists `status` as an enum and tells Claude to always set it to `"SCHEDULED"` and never to `"PUBLISHED"`. Every request body sent to `POST /marketing/v3/social/posts` therefore contains this line:

```
"status": "SCHEDULED"
```